A partner reviewing a draft patent chart worries that it could overstate the client's position. Some rows depend on how a disputed word is read, some rely on features that are similar but not identical, and the client also wants to blame the defendant for its customers' conduct.

Three patent-mode guardrails in the `/claim-chart` skill (litigation-legal plugin, Anthropic's claude-for-legal repository) cover these concerns. First, every construction-dependent row, meaning one that turns on how a disputed term is construed, must state the construction assumed and the construction under which the mapping fails. Second, a doctrine-of-equivalents (DOE) mapping, based on function-way-result or insubstantial differences, "is not equivalent to a literal one," and Claude is told to flag prosecution history estoppel and dedication-to-the-public risks for each element. Third, indirect infringement stays separate: induced and contributory infringement must not be folded into direct-infringement rows.